`{region}` is the placeholder in the endpoint URL for Claude in Amazon Bedrock: `https://bedrock-mantle.{region}.api.aws/anthropic/v1/messages`. Filling it with `us-east-1` gives `https://bedrock-mantle.us-east-1.api.aws/anthropic/v1/messages`. What gets sent to that address has the same shape as a Claude API request body, with fields such as `model`, `max_tokens` and `messages`:

```json
{
  "model": "anthropic.claude-opus-5-5",
  "max_tokens": 1024,
  "messages": [
    {"role": "user", "content": "Hello, Claude"}
  ]
}
```

Streaming from this endpoint uses standard SSE (server-sent events).